On a Friday afternoon, a wholesale bakery's general manager wants to learn whether the week went to plan. A list of upcoming tasks, the kind of thing he reads at the start of the week, would not answer his question.

Anthropic's Small Business plugin draws this line in the business-pulse skill, which has a Monday preset and a Friday preset. They are the same skill with different framing, and the skill calls them "genuinely different documents." Monday should lead with the week's commitments and the single most important thing to act on. Friday should lead with what actually happened against what was expected.

The skill states the failure directly: "A Friday recap that reads like a Monday brief is a Monday brief sent on the wrong day." The manager's Friday report should therefore open with results compared to expectations.